**How much time you have to fix a broken bucket**

On Friday evening, a permissions cleanup at an event-planning startup breaks writes to the Google Cloud Storage bucket behind its Claude workspace. The developer who spots the problem considers leaving it until Monday, or moving the workspace to different storage in the meantime.

Either choice can lose data. The bucket is customer-owned storage in Enterprise Frontier Safeguards (EFS), the beta Claude Platform offering that keeps a workspace's Sealed Safety Data in your own cloud account. When a write fails, Anthropic retries it. To avoid losing that data, restore the bucket within about 46 hours of the request and keep each workspace on it.

Anthropic stops retrying by about 72 hours after the request and then deletes the data. Nobody can recover it, and it doesn't go to Anthropic-managed storage as a fallback. The developer should restore the bucket as soon as possible.